**When dynamic context injection takes effect**

Dynamic context injection, the Claude Code skill syntax of an exclamation mark plus a backticked shell command, works by substitution. Each command's output replaces its placeholder before Claude sees the skill content, as the skills reference of the claude-code-setup plugin (anthropics/claude-plugins-official) states. Take a skill containing this line:

```yaml
- Branch: !`git branch --show-current`
```

By the time Claude reads it, the command text is gone and the command's result, the current branch, stands in its place.